Starting from 1024 tokens, a doubling strategy tries 2048, then 4096, then 8192 before giving up on a response that keeps getting cut off. The beta tool runner in the Claude TypeScript SDK supports this when you react only to truncated turns and leave the rest untouched for the runner to append.

```typescript
const MAX_TOKEN_CEILING = 8192;

for await (const message of runner) {
  if (message.stop_reason !== "max_tokens") continue;
  const current = runner.params.max_tokens;
  if (current >= MAX_TOKEN_CEILING) break;
  const doubled = Math.min(current * 2, MAX_TOKEN_CEILING);
  runner.setMessagesParams((params) => ({ ...params, max_tokens: doubled }));
}
```

The truncated message is thrown away and the turn repeated with the larger budget because of `setMessagesParams()`.